Helping clients operationalize AI-led decisions safely and securely is the purpose of the industry-specific platforms that UST brings to market, in the view of its top executive. The executive credited the combination of Claude with the company's engineering and industry expertise for making those platforms possible. The claim was made by UST Chief Executive Officer Krishna Sudheendra in claude.com's customer story about the digital transformation company.